Priya runs operations for a small analytics agency and keeps a hand-edited spreadsheet of who belongs to the team's Workspace. The sheet drifts out of date every time someone joins a project, and she wants a script to pull the real roster instead.

The Claude API has an endpoint for this job, List Workspace Members, found among the beta organization endpoints of the API reference. It returns the members of a single Workspace. The call is an HTTP GET in which the Workspace's ID fills the placeholder in the path:

```
GET /v1/organizations/workspaces/{workspace_id}/members
```

Because one request covers one Workspace, Priya's script sends a separate request for each Workspace she tracks. The members arrive in the response's `data` array, one page at a time.